One eval pass gave a circuit-debugging assistant on the Claude API a score just one point above its required minimum, and the team lead asks whether the cheaper configuration is ready. A single repeat with that margin is not reliable evidence of a pass.

In a measured migration on a frontier-hard eval, the winning configuration drew 11 of 20 on the selection pass, the run used to choose it. Three fresh confirm runs of the identical configuration then drew 11, 6 and 11. Nothing had changed between runs, so a one-point margin at one repeat can turn out to be a 6. The team should measure its noise bar before searching, using repeat runs of the incumbent configuration or pass@k over existing results files. Any candidate whose margin over the quality floor falls inside that bar gets a second run before it is accepted.